**New to this, sorry. How is an "AI agent" different from the generative AI tools we already have, and why would finance in particular care?**

Anthropic's article "Building AI agents for financial services" draws the line at autonomy. Generative AI tools depend on constant human input and oversight, whereas agents are autonomous systems that handle long-running, context-heavy tasks with minimal, if any, intervention. Anthropic says the shift is especially welcome in finance because data there often lives in fragmented systems that don't talk to each other, which hides the full picture of a customer's financial health. Agents can ingest information from multiple unrelated sources and process different kinds of data, including transaction records, market data and regulatory documents, then act within existing financial workflows.